A game developer commits his work after every small change and has never asked Claude Code to undo an edit. He works in the terminal and would rather the tool stopped keeping its own copies of the files Claude changes.

Those copies are file checkpoints, and the `fileCheckpointingEnabled` setting controls them. It defaults to `true`. He can put this in a Claude Code `settings.json`:

```json
{
  "fileCheckpointingEnabled": false
}
```

With `false`, an interactive terminal session takes no snapshots. The cost is that `/rewind`, the command that restores files from those snapshots, can't bring his files back there. The key isn't the right switch for the VS Code extension's chat panel or the desktop app's Code tab; for those, Claude Code uses the `CLAUDE_CODE_DISABLE_FILE_CHECKPOINTING` environment variable.